`/claude-api latency-optimize` exists to shorten the time people wait for a Claude API task to complete, so it steps aside for traffic that nobody waits on. In that case the workflow says so and points to two other places: Batch Processing, and the sibling subcommand `/claude-api cost-optimize`. Working out what people actually wait for is part of the workflow's first reading of the code and any timing logs.